**Large sandbox profiles on Linux in Anthropic Sandbox Runtime**

Anthropic Sandbox Runtime (srt) enforces filesystem restrictions on Linux with `bubblewrap`, turning its configuration into a profile of mounts and wrapping the user's command in a string that runs as one argument of `sh -c`. When a profile is too large for that argument, srt writes the mounts to an unnamed file (`O_TMPFILE`) that the wrapping process holds open and bubblewrap reads through `--args`.

Because the file never has a name, nothing can replace it between the wrap and the execution. A command the process has sandboxed cannot do so, nor can a sandbox that another process of the same user started with tmpdir writable, nor a rename of a directory above `TMPDIR`. Each sandbox the library starts also has its own PID namespace and a fresh `/proc`, which puts `/proc/<wrapping pid>` out of its reach. One case is not covered: a same-user process outside any sandbox can read a pending profile through `/proc`. Such a process can already read the wrapping process's memory, so it learns nothing new.

The mechanism has conditions. The wrapped string has to run while the process that produced it is alive, and before `cleanupAfterCommand()` releases the profile. The host needs a directory that takes an `O_TMPFILE` file (`os.tmpdir()`, else `/dev/shm`) and a readable `/proc/self/fd`. Lacking them, srt refuses an over-long profile at wrap time and gives the reason; it does not fall back to a named file. Profiles that fit the command line use none of this.

The unnamed file does not remove every ceiling. bubblewrap parses at most 9000 arguments, about 3000 mounts, and a profile past that fails at wrap time with an error. So does a command that is too long for one argument by itself.